**Permitted fallback models and the middleware's open-ended list**

Permitted fallback models matter for price, not for eligibility, in the Claude SDKs' client-side refusal fallback middleware (beta). The middleware's fallback list, which names the models to try after a refusal, accepts any model and has no length limit. When a model outside the permitted fallback models answers a retry, it does so at the normal price and no credit applies.